The Grafana MCP Server is a plugin listed in the Claude marketplace on claude.com, at `https://claude.com/marketplace/plugins/grafana-mcp-server`. Its listing describes it as "An MCP server giving access to Grafana dashboards, datasources, alerting, and more". The page carries an "Add to Claude" link for adding the plugin, followed by a list of the tools that the server offers, such as `get_dashboard_by_uid`, `create_datasource` and `alerting_manage_rules`.